**Moving our MCP tunnel to a new cluster: leave `setup.skip` as it is?**

*Our Claude Enterprise MCP tunnel stack is synced by Argo CD and uses our own CA. `setup.skip` has been `true` since the first sync. We're rebuilding on a fresh cluster.*

Change it for one sync. Set `setup.skip: false`, run a single full sync so that the setup component executes, then return the value to `true`.

With your own CA, four situations call for this one-time run:

- You move to a new cluster, as you're doing.
- You have a new CA, at the sync in the procedure for replacing your own CA.
- The Secret that the setup component created is lost.
- The tunnel ID or domain is new, at the sync that corrects a wrong MCP tunnel domain or ID.